A member's own Amplitude connector on claude.ai is a different thing from the Amplitude connector that an admin adds to Claude Tag. The personal connector applies in one-to-one DMs, while the Claude Tag connector is one that Claude holds for the organization and uses in channels where it is on. Claude can use a member's personal connector in a channel too, but only for that member's own tasks and only after the member allows it.